The monthly spend limit is the control for capping the cost of Claude Tag on-call, the Team and Enterprise feature that has Claude watch monitoring tools or join incident channels in Slack. The on-call work that Claude does is billed to the organization as usage. Setting the limit is optional, and it puts a monthly cap on that usage spending.